# Questions and answers: the two tool runners in the Anthropic TypeScript SDK

**What are the two runners?**
Both are beta helpers. `client.beta.messages.toolRunner` works on a message conversation. `client.beta.sessions.events.toolRunner(...)`, a `SessionToolRunner`, is its counterpart for managed-agents sessions served from a self-hosted environment.

**How do I see the state of a messages run?**
Read `BetaToolRunner.params`, which gives read-only access to the current conversation parameters. `runner.params.model` returns the model, and `runner.params.messages.length` returns the number of messages.

**How do I see what happens in a session?**
Iterate the `SessionToolRunner`. For each call the session is waiting on, it runs the matching tool, posts the result, and yields a `DispatchedToolCall`, so using it directly lets you observe every call.

**Does the session tool runner send heartbeats?**
No. It sends none for the work item. The self-hosted worker, `client.beta.environments.work.worker({ ... })`, does that.

**Do tool calls overlap in a self-hosted environment?**
By default they run one at a time. A higher `maxConcurrentCalls` makes the calls of different session threads run concurrently, and `null` removes the limit. Either choice requires tools that are safe to call concurrently.

**Can a session's tool call end early?**
Yes. In a self-hosted environment an interrupt can cancel a call, and so can the 325 s limit. A custom tool should take the second argument of `run` and honor `context?.signal`. Here `longTask` stands for your own async function:

```ts
run: async (input, context) => longTask(input, context?.signal),
```